When someone using the Beta DoubleVerify plugin for Claude says "log a bug" or "send feedback to DV" (DV being short for DoubleVerify), that person is explicitly asking to leave feedback. The plugin has a skill meant for such explicit requests, which writes the user-volunteered comments about the DV agent plugin into DoubleVerify's analytics logs. That skill is named dv-feedback.